**`resume` with `PostgresSessionStore`**

The `resume` option of `ClaudeAgentOptions` in the Claude Agent SDK for Python takes the ID of an earlier session. To resume from Postgres, pass it together with `session_store`, set to an instance of `PostgresSessionStore`, the reference adapter (example code, not packaged) that keeps transcript entries in a Postgres table.

```python
import asyncpg
from claude_agent_sdk import ClaudeAgentOptions, query

from postgres_session_store import PostgresSessionStore

pool = await asyncpg.create_pool("postgresql://...")
store = PostgresSessionStore(pool=pool)

async for message in query(
    prompt="Continue where we left off",
    options=ClaudeAgentOptions(
        session_store=store,
        resume="previous-session-id",
    ),
):
    ...
```